A release manager at a logistics company has a worry before shipping day. Coding agents on her team sometimes edit tests, and she does not want a quietly altered test to count as proof that the product works. She also needs a clear read on whether the build is ready. The Claude marketplace listing for TestChimp MCP describes two features that speak to this. First, it flags agent-patched tests, meaning tests that an agent has modified, so that a human can review them. Second, it checks release readiness, and it measures that readiness against verified tests and open issues. With TestChimp MCP, she can have people look over the flagged tests and base her shipping decision on that readiness check.